**Q: I'd like Claude Code to think through a design and show it to me before it writes any code. What handles that?**

Two built-in tools handle it, one at each end of the planning. `EnterPlanMode` has Claude design an approach before coding, and that design work takes place in plan mode or in a sidebar. `ExitPlanMode` presents a plan for your approval and exits plan mode. So the first tool starts the design step, and the second is the one that puts the plan in front of you to approve. Both names are the exact strings that Claude Code uses for these tools in permission rules, subagent tool lists and hook matchers.